Conductor, the agent builder that Cresta made on the Claude Agent SDK, cut initial deployment time roughly in half, according to Cresta. The figure is the company's own report, and it applies to early use cases across Cresta and its partners. It appeared in Anthropic's October 5, 2026 article on how Cresta turned its customer experience expertise into an agent builder.